A laundromat chain's assistant asks which washers are free, and the chain's server fetches the answer correctly. The agent never mentions it, though, because the server only writes the answer to its log.

In Claude Managed Agents, the output of a custom tool that runs on the host has to go back to the session as a `user.custom_tool_result` event. The agent's request arrived as an `agent.custom_tool_use` event, and that event's ID links the reply to the call. In TypeScript, inside the handler for an allowed call:

```ts
await client.beta.sessions.events.send(session.id, {
  events: [{
    type: 'user.custom_tool_result',
    custom_tool_use_id: event.id,
    content: [{ type: 'text', text: JSON.stringify(result) }],
  }],
})
```

Here `event` is the `agent.custom_tool_use` event and `result` is the washer data the server fetched. The `content` array carries a text block, so the object is serialized with `JSON.stringify`.